**Worked example: which period does the `catalysts` command cover?**

An analyst has installed the equity-research vertical plugin from anthropics/financial-services, Anthropic's GitHub repository of reference agents, skills and data connectors for financial-services work. She wants a look at upcoming catalysts, meaning events that may move the stocks she follows. The plugin's slash command for this job is `catalysts`, described as "View or update the catalyst calendar" and defined in the file `plugins/vertical-plugins/equity-research/commands/catalysts.md`.

*Case 1: no argument.* She runs the command and types nothing after it. Because no timeframe has been provided, the command's instructions direct Claude to the default window, which is the next 2 weeks.

*Case 2: the sample argument.* She follows the command's argument hint, `[timeframe, e.g. 'next 2 weeks']`, and supplies 'next 2 weeks'. Claude is told to use the timeframe it receives. Here that timeframe matches the default, so the period is the same as in the first case.

*Case 3: a different period.* She supplies some other timeframe. The rule is "If a timeframe is provided, use it", so her period replaces the two-week default.

Only the time window depends on the argument. In all three cases the command tells Claude to load the same skill, `catalyst-calendar`, and to use it to build or review upcoming catalysts across the coverage universe, the group of companies under coverage.

Whichever period she chooses, the analyst remains responsible for checking the result. According to the repository's README, nothing in it is investment, legal, tax or accounting advice, and users are responsible for verifying outputs and for complying with the laws and regulations that apply to their firm.